**What's the npm package for the TypeScript Claude Agent SDK, and how can I tell which version I ended up with?**

The package is `@anthropic-ai/claude-agent-sdk`. The `/new-sdk-app` command in Anthropic's agent-sdk-dev plugin installs it with the `@latest` tag, or alternatively by specifying the latest version number:

```bash
npm install @anthropic-ai/claude-agent-sdk@latest
```

There are two ways to see what was installed. You can open `package.json` and read the version there, or you can ask npm:

```bash
npm list @anthropic-ai/claude-agent-sdk
```

The command instructs Claude to make one of these checks after installation. The package's npm page is https://www.npmjs.com/package/@anthropic-ai/claude-agent-sdk, where Claude can look up the latest version before installing.